Three tool calls in one Claude response get three results, and all three travel in a single user message. In the Anthropic Java SDK's beta types, each result names its call by ID. For a `BetaToolUseBlock` named `toolUseBlock` and the object `result` that the tool returned:

```java
BetaContentBlockParam entry = BetaContentBlockParam.ofToolResult(
    BetaToolResultBlockParam.builder()
        .toolUseId(toolUseBlock.id())
        .contentAsJson(result)
        .build());
```

The entries, one `tool_result` for every `tool_use` block, are gathered in a `List<BetaContentBlockParam>` and passed to `addUserMessageOfContentBlockParams` on the beta `MessageCreateParams.Builder`.